**Q: I heard the Alpha Vantage connector for Claude only gives old closing prices, and only for individual stocks. Is that right?**

No, on both counts. The Alpha Vantage MCP Server in the Claude marketplace provides real-time as well as historical stock prices, along with quotes and price history for any ticker. Its coverage goes beyond individual stocks to ETFs (exchange-traded funds), mutual funds, options, forex (foreign exchange), commodities and global indices. On data quality, the marketplace listing says the server is "Licensed by major global exchanges for institutional-grade accuracy." That wording is the listing's own claim about the product.